**Q: I'm scripting admin tasks in TypeScript and want to reach our organization's Claude Code managed settings. Where in the Anthropic SDK do I start looking?**

Start at `client.beta.organization.claudeCode.managedSettings`. It sits in the beta namespace of the Anthropic TypeScript SDK (anthropic-sdk-typescript) and has three sub-resources:

- `configuration` holds the managed settings configuration and maps to `/v1/organizations/claude_code/managed_settings/configuration`.
- `rbacGroups` holds the managed settings of individual RBAC (role-based access control) groups and maps to `/v1/organizations/claude_code/managed_settings/rbac_groups`.
- `rbacGroupDefault` holds the RBAC group default and maps to `/v1/organizations/claude_code/managed_settings/rbac_group_default`.

All three HTTP paths share the prefix `/v1/organizations/claude_code/managed_settings/`. The TypeScript names are camelCase and the URL segments are snake_case, so `rbacGroupDefault` in code corresponds to `rbac_group_default` in the path.